**The older token cap on Claude's reasoning in the Python SDK**

Balancing response quality against token usage in the Python Claude Agent SDK was first handled, in release 0.1.6, by capping how many tokens Claude's internal reasoning could be allocated. That cap was later deprecated: release 0.1.36 added a `thinking` field to `ClaudeAgentOptions` and gave it precedence over the older setting. Code written between those releases may still contain the older setting, whose name is `max_thinking_tokens`.